**Q: For the Slack × Claude Managed Agents quickstart, Claude should just run `ant apply .` from the project folder, shouldn't it?**

No. The quickstart's CLAUDE.md says to name the directories rather than `.`, so the provisioning call lists `agents` and `environments` explicitly. It also tells Claude to pass `--yes`, because `ant apply` has a confirmation prompt and Claude has no terminal in which to answer it:

```bash
ant apply --yes agents environments
```

The alternative flag is `--dry-run`, which shows the plan first. The command is run from the quickstart directory and calls for ant 2.0 or later.